**I'm new to this plugin and like to know where my stuff ends up on disk. Where does employment-legal put a matter's files, and what's in each?**

The matter-workspace skill in the employment-legal plugin (Anthropic's claude-for-legal repository) gives each matter a folder named by its slug, the matter's short identifier:

```
~/.claude/plugins/config/claude-for-legal/employment-legal/matters/<slug>/
├── matter.md
├── history.md
├── notes.md
└── outputs/
```

`matter.md` records the client, counterparty, matter type, key facts and overrides. `history.md` is a dated log of events, decisions, drafts and reviews. Free-form working notes go in `notes.md`. The `outputs/` subfolder is optional and holds skill outputs produced for that matter. A matter with the slug `zenith-renewal`, for instance, lives in `matters/zenith-renewal/`.